**Decision guide: which React Spectrum (S2) tool matches your question?**

The React Spectrum (S2) plugin for Claude offers six tools for browsing the documentation of React Spectrum, Adobe's component library. Its marketplace listing describes three jobs: listing and reading pages, searching for available icons and illustrations, and looking up available styling token values. The tool names line up with those jobs, and the grouping below follows the names.

**Do you need to find or read a documentation page?** Three tools have "page" in their names:

- `list_s2_pages` corresponds to listing the pages.
- `get_s2_page_info` is named for information about a page.
- `get_s2_page` corresponds to reading a page.

**Are you looking for an icon or an illustration?** There are two search tools, one for each kind of asset:

- `search_s2_icons` is the search for available icons.
- `search_s2_illustrations` is the search for available illustrations.

**Is your question about styling?** One tool remains, `get_style_macro_property_values`, and it matches the job of looking up which styling token values are available.

Counted by job, the six tools divide into three for pages, two for icons and illustrations, and one for styling values. Five of the names contain `s2`, and `get_style_macro_property_values` is the only one without it.